**Q: Code Mode not starting in Claude Code. No error, no message about it anywhere. What do I check?**

When Claude Code prints nothing at all about Code Mode (the experimental feature in which Claude makes tool calls from JavaScript it writes), check two things in order.

First, check the version:

```bash
claude --version
```

Code Mode needs v2.1.323 or later, so update if yours is older.

Second, check the environment variable `CLAUDE_CODE_EXPERIMENTAL_CODE_MODE`. It should be `1` in your shell or in your user settings. Look for a leftover `0` too, and remove it wherever it appears: your shell, your user settings, and any file you pass with `--settings`.